**Must I call the revoke endpoint before reconnecting someone whose profile already reads Unlinked?**

No. In Linked billing, part of the Claude Platform OAuth beta service, a connection is the record that ties a customer's Claude organization to the user profile you created for them. **Unlinked** means that this connection has already ended, so a revocation request would have nothing to act on. Send the customer to approve your app again, and skip the unlink.

Pay attention to which profile the approval uses. Pass the `uprof_…` ID that you already have on file for that customer. If you create a second user profile for the same customer, their usage history gets split between the old profile and the new one.